`ZoomCCItem` needs the right type of identifier for the service being opened in the Zoom Contact Center Android SDK. According to the Contact Center Android troubleshooting guide in the Zoom plugin for Claude, supplying the wrong identifier type there is the cause when the video or chat UI does not open. The guide assigns the two identifiers as follows:

- `entryId` for chat, video and ZVA
- `apiKey` for scheduled callback and campaign